Before leaving for the night, Ingrid starts a long refactoring job in Claude Code on her lab's simulation code. In the morning she finds that it stopped after a few minutes and has been waiting ever since for her to approve one tool call.

The fix is `permissions.denyInsteadOfPrompting`. With this Claude Code setting, a tool call that would wait on a permission prompt is denied, so a session nobody is watching keeps working. The call is refused, not approved: Ingrid gives up that one action and the session moves on.

Placement matters here. The key can go only in user settings (`~/.claude/settings.json`) or in managed settings that an organization deploys. It does not belong in a project's `.claude/settings.json` or `.claude/settings.local.json`. Ingrid therefore adds it to her user file instead of the simulation repository.